`client.beta.sessions.events.list()` reads the events of a Claude Managed Agents session from the Python SDK, and `client.beta.sessions.events.stream()` is its streaming counterpart. Both methods live in the SDK's `beta` namespace, and both deal with timeout and retry in a sane way. For that reason they are preferred over skipping the SDK and writing a raw HTTP poll loop, where the read timeouts of `requests` and `httpx` apply per chunk and do not limit the total duration of a call.